**How many compartment IDs should I be collecting?**

*Hi all, admin for a Claude Enterprise org here. I assumed I'd have to gather a pile of compartment IDs for our AWS KMS key policy, and I've been hunting around for a list. Where are they?*

There's no list to gather: a Claude Enterprise organization has one compartment ID. You'll find it in claude.ai. Open **Organization settings**, go to the Data and privacy page (https://claude.ai/admin-settings/data-privacy-controls), and find the **Encryption keys** section. Copy the compartment ID from your key there. That single value is what fills the `kms:EncryptionContext:anthropic:compartment_uuid` array when you add the optional compartment condition to the policy of your customer-managed encryption key (CMEK).